**When Claude Code should be allowed to continue**

Work with Claude Code should advance only once the functionality in hand is solid, according to Anthropic. The way to check is to run the tests and review the code changes following every implementation step. Claude Code can assist by analyzing test results and spotting issues, while the user holds it back until the current piece works. Anthropic's guide on scaling agentic coding names this practice "Validate at each checkpoint."